**Q: I assume I have to run `docker build` on my laptop before deploying the claude-cookbooks research agent to Modal. Correct?**

That assumption is mistaken: the build happens remotely on Modal. To deploy the research agent from Anthropic's claude-cookbooks repository, change into `claude_agent_sdk/` and run the deploy script:

```bash
cd claude_agent_sdk/
python hosting/modal/modal_app.py
```

The script does three things. It builds the Dockerfile on Modal, using `claude_agent_sdk/` as the build context, which is the same context the local build uses. It then starts a Modal sandbox running `serve`. Finally, it prints a tunnel URL through which the agent can be reached.